**Q: One of our Claude API federation rules stopped handing out tokens. How do I tell if someone turned it off, and who did it?**

Look at `archived_at` on the `FederationRule` object. If that date-time field is set, the rule is archived and rejects token exchange.

Three fields record who acted on the rule:

- `created_by_actor_id` holds the actor that created it.
- `updated_by_actor_id` holds the actor that last updated it.
- `archived_by_actor_id` holds the actor that archived it.

Each is a tagged ID that starts with `user_` or `svac_`, and each can also be null. The matching timestamps are `created_at`, `updated_at` and `archived_at`. For your case, `archived_by_actor_id` identifies who archived the rule, and `archived_at` tells you when.